# Code review: a Bash guard in the Python Claude Agent SDK

The change under review adds a `PreToolUse` hook, a check that runs before a tool call executes.

```python
async def audit_bash(input_data, tool_use_id, context):
    command = input_data.get("tool_input", {}).get("command", "")
    if "rm -rf" in command:
        return {
            "hookSpecificOutput": {
                "hookEventName": "PreToolUse",
                "permissionDecision": "deny",
                "permissionDecisionReason": "Destructive command blocked",
            }
        }
    return {}

options = ClaudeAgentOptions(
    setting_sources=["project"],
    hooks={
        "PreToolUse": [
            HookMatcher(matcher="Bash", hooks=[audit_bash]),
        ]
    },
)
```

**Signature: correct.** The async callback receives three positional arguments. `input_data` is a HookInput dict holding `tool_name`, `tool_input` and `hook_event_name`. `tool_use_id` is typed `str | None` and identifies the tool call being intercepted. `context` is a HookContext set aside for future abort-signal support, so leaving it unused is fine.

**Registration: correct.** The `hooks` dict in `ClaudeAgentOptions` maps the event name to a list of `HookMatcher` objects, and `matcher="Bash"` ties the callback to Bash commands.

**Deny path: correct.** Returning `permissionDecision` as `"deny"` blocks the command, and `permissionDecisionReason` gives Claude the reason.

**Fallthrough: fix the PR description.** It says the final `return {}` approves safe commands. An empty dict records no decision at all, and the command continues through the normal permission flow.

**One thing to check before merging.** This callback is a programmatic hook: it is passed to `query()` through the options, runs in our application process and can return a structured decision. Because `setting_sources` includes `"project"`, the filesystem hooks, which are shell commands defined in `.claude/settings.json`, load too. Those are the hooks configured for interactive Claude Code sessions, and they run alongside this callback. Please confirm that we want both.